Mei has two versions of her library catalogue's logo, one drawn for pale backgrounds and one for dark ones. She is building a server that AI clients connect to and does not know how to describe both pictures so that a client can tell them apart.

In the Model Context Protocol (MCP) specification, version 2026-07-28, the `icons` property is an array of `Icon` objects, so each version gets its own entry. Only `src`, the URI of the image, is required. Three fields are optional: `mimeType`, for when the server's type is missing or generic; `sizes`, an array of size strings; and `theme`, either `light` or `dark`, which states the preference for the icon background.

```json
"icons": [
  {
    "src": "https://example.com/logo-light.png",
    "mimeType": "image/png",
    "sizes": ["48x48"],
    "theme": "light"
  },
  {
    "src": "https://example.com/logo-dark.png",
    "mimeType": "image/png",
    "sizes": ["48x48"],
    "theme": "dark"
  }
]
```